**Q: Which slash commands in Cowork's Engineering plugin help with on-call work?**

Two skills in the Engineering plugin for Claude Cowork are relevant here. The first, `/standup`, generates a standup update from recent activity, and it makes a good base for a shift summary such as an on-call handoff brief. The second, `/incident-response`, runs an incident response workflow: it triages, communicates and writes the postmortem. Pick `/standup` when you want a recap of what happened over a period, and pick `/incident-response` when you have a specific incident to work through. Both are starting points, and you can edit a plugin skill like `/standup` with your own feedback so that it follows your team's practices.